Both `max_tokens` and `stop_sequence`, when they appear in the `stop_reason` field of a Claude API Messages response, point back to a setting the developer chose. The first says that generation reached the request's `max_tokens` limit, and the remedy is to increase that limit or use streaming. The second says that generation hit a custom stop sequence. Neither is the same as `end_turn`, the value reported when Claude finished its response naturally.